School administrators juggling room bookings use a Java timetable assistant in which Claude queries free slots. The developer currently loops over finished `BetaMessage` objects and wants staff to see activity sooner.

In the Claude Java SDK, the tool runner (beta) executes tools when Claude requests them and is represented by `BetaToolRunner`. Calling `runner.streaming()` on it provides a `StreamResponse<BetaRawMessageStreamEvent>` for each turn, and `stream.stream()` exposes that turn's events. One obligation comes with it: every `StreamResponse` must be closed after use. Wrapping each one in `try (stream)` closes it when the block exits.

```java
AnthropicClient client = AnthropicOkHttpClient.fromEnv();
// findFreeSlots is a BetaRunnableTool
BetaToolRunner runner = client.beta()
    .messages()
    .toolRunner(MessageCreateParams.builder()
        .model(Model.CLAUDE_OPUS_5_6)
        .maxTokens(1024)
        .addUserMessage("Which rooms are free on Tuesday morning?")
        .addTool(findFreeSlots)
        .build());

for (StreamResponse<BetaRawMessageStreamEvent> stream : runner.streaming()) {
    try (stream) {
        stream.stream().forEach(event -> IO.println("event: " + event));
    }
}
```